While reviewing a pull request, a release manager at a game studio sees no mention of beta opt-ins in a block that reads a Claude agent setup. She asks whether the request will be missing the flag for the Managed Agents beta.

It will not be. The `anthropic_beta_deployment` data source in the Anthropic Terraform provider (`anthropics/anthropic`, public beta) always sends `managed-agents-2026-04-01` in the `anthropic-beta` header, so nobody has to list that value. The optional `betas` argument, a List of String, exists for further values. Whatever it holds is sent in addition to `managed-agents-2026-04-01` and in addition to the provider's own `betas`. If the team needs more values on this one lookup, they add them there:

```hcl
data "anthropic_beta_deployment" "studio" {
  deployment_id = var.deployment_id
  betas         = var.extra_betas
}
```